**Q: From what I can tell, creating a Plugin with the Claude Platform Organization API also creates its first version, so I don't need a separate upload step at the start. Have I got that right?**

You have. Create Plugin does both in a single request: you upload the version's files, and it creates an organization-owned Plugin together with its first version. Get Plugin then retrieves a Plugin by ID:

```
POST /v1/organizations/plugins
GET /v1/organizations/plugins/{plugin_id}
```

The `POST` line is Create Plugin and the `GET` line is Get Plugin. Adding another version later uses a different endpoint, Create Plugin Version, at `POST /v1/organizations/plugins/{plugin_id}/versions`.